Priya got a sample program running for her podcast hosting platform: the agent starts a pretend deployment and drafts a release note meanwhile. Now she wants it to do real work.

The program is the Python tutorial client for async tools in Claude Managed Agents (beta, header `managed-agents-2026-04-01`), which run a custom tool in the background while the client messages the agent. Moving it into an application takes two changes. First, she replaces this stand-in with her own deployment code:

```python
def run_deploy(tool_input: dict[str, object]) -> str:
    time.sleep(2)
    if "branch" not in tool_input:
        raise ValueError("branch is required")
    return "Deployed to staging."
```

The calling code already catches an exception from `run_deploy` and sends a `user.custom_tool_result` with `is_error` set to `True`, because a call stays open until it has a result. Second, she must handle failures herself, such as an event stream from `client.beta.sessions.events.stream(session_id)` that ends early.